An open-source maintainer named Tomás wants his Claude Code plugin to say who wrote it and where its code is hosted. He is unsure how to structure those two entries.

The plugin-structure skill's manifest reference, in the plugin-dev plugin of anthropics/claude-plugins-official, shows one way in its complete sample `plugin.json`, the plugin's manifest file. Both entries are written as objects there. `repository` holds a `type` and a `url`, while `author` holds a `name`, an `email` and a `url`:

```json
{
  "author": {
    "name": "DevOps Team",
    "email": "devops@company.com",
    "url": "https://company.com/devops"
  },
  "repository": {
    "type": "git",
    "url": "https://github.com/company/devops-plugin.git"
  }
}
```

These values belong to an invented plugin and are placeholders. Tomás keeps the shape and substitutes his own name, email address, website and Git URL.